A paralegal has a folder mixing two kinds of documents from a firing dispute: some show the employee was qualified and replaced, and others suggest the employer's stated reason was not the real one. She is unsure whether they belong together. The Title VII disparate treatment template in the claim-chart skill of Anthropic's claude-for-legal repository says: "The chart should separate prima facie evidence from pretext evidence."

The reason is McDonnell Douglas burden-shifting, which the template describes in stages. The plaintiff first makes the prima facie case: protected class, qualification, adverse action and an inference of discrimination. The burden then shifts to the defendant to articulate a legitimate nondiscriminatory reason, and afterward back to the plaintiff to show pretext. She files the qualification and replacement records as prima facie evidence, and the documents undercutting the employer's explanation as pretext evidence, for the attorney's review.